`cowork_daily_active_user_count`, `cowork_weekly_active_user_count` and `cowork_monthly_active_user_count` are number fields included in each daily entry from the Claude API's Get Activity Summaries endpoint, `GET /v1/organizations/analytics/summaries`. They count users with Cowork activity on the requested day, in the 7-day rolling window and in the 30-day rolling window, respectively. The endpoint is open to organizations on a Claude Enterprise plan and takes an API key with the `read:analytics` scope.